`private_key` holds an unencrypted RSA private key in PEM format for an `oauth2_jwt_bearer` Claude Tag Bundle credential, and the API never returns it. In the Claude API's beta Update Bundle Credential endpoint, it is required when the update changes another field of `auth` or lets the credential match requests that it did not match before. A new key sent alone keeps the current `token_endpoint`, the HTTPS URL that exchanges the JWT for an access token, so check that URL first.

```json
{
  "auth": {
    "type": "oauth2_jwt_bearer",
    "private_key": "<RSA private key in PEM format>"
  }
}
```